The **Web Search** connector in Claude Desktop reaches web search on the agency's Claude for Government host over HTTPS. A firewall or secure web gateway that filters traffic by application can classify this connection as Model Context Protocol (MCP) traffic and block it, even when the host itself is allowed. In that case web search is on for the organization and chat works, yet **Web Search** shows as not connected under **Plugins > Connectors** (**Customize > Connectors** on earlier versions), and **Connect** fails.